**Q: What does the session skill in Anthropic's law student plugin actually do?**

The `session` skill belongs to the law-student plugin in Anthropic's claude-for-legal GitHub repository. It runs a focused study session on a single subject, with a number of questions (N) that the student picks. The session can use one of three methods: MBE questions, essay prompts or flashcards. Besides asking the questions, the skill tracks how the student performs and updates the student's study plan. A student who wants ten Evidence questions in one sitting, with the results counted toward what the plan suggests later, is the typical user.